**Claude Code's `dontAsk` permission mode**

*So `dontAsk` means Claude Code won't ask and will just go ahead with everything, yes?*

It's the reverse. Setting `permissions.defaultMode` to `"dontAsk"` makes Claude Code automatically deny any call that would normally have shown a permission prompt. One exception: a mod you've installed may still approve some of those calls.

Plenty continues to run without interruption: file reads within your working directories, other actions that require no approval, and tools you've pre-approved. Reads from network paths are the carve-out and don't run this way.

```json
{
  "permissions": {
    "defaultMode": "dontAsk"
  }
}
```

The mode that runs everything without asking is `"bypassPermissions"`. Cloud sessions don't honor `dontAsk` from this key.